**Rebuilding a thinking block from a stream**

A thinking block's text reaches a streaming client of the beta Claude Messages API in increments. To recover the block's complete `thinking` value, the client joins the pieces in the order they arrive, appending each new string to the text collected so far. Those pieces are the `thinking` strings inside `thinking_delta` objects, which are delivered as the `delta` of `content_block_delta` events.